Before approving a new integration, Devon, the lead engineer of a logistics startup, asks what access the tool will actually use on the company's repository. His team wants Claude to edit code and reply to tickets on GitHub.

The integration is the Claude Code GitHub Action, which runs Claude Code in GitHub workflows and is set up by installing the Claude GitHub App. The action depends on three of that app's permissions, all granted as read and write:

- **Contents** lets Claude modify files in the repository.
- **Issues** lets Claude respond to issues.
- **Pull requests** lets Claude create PRs and push changes.

Devon should expect the installation screen to list more than these three. The Claude GitHub App also serves other Claude features, so installing it grants the additional permissions those features use, even though the Claude Code GitHub Action itself relies only on Contents, Issues and Pull requests.